A folder full of files named "proposal_final," "proposal_final_v2" and "proposal_final_Marco_edits" is how Dana's grant-writing team knows a deadline is close. Someone downloads the draft, edits it and emails it back, and then two people discover they changed different copies.

Shared artifacts in Claude remove that loop. An artifact is something Claude creates from a chat, such as a doc, and once Dana shares it, her team works on the same doc together inside Claude. Everyone sees each other's comments and changes as they happen, so nobody has to download, share, edit and send back a file.

To switch over, Dana asks Claude to create the proposal as a doc and then shares it with teammates from her organization. The artifacts she can make and share depend on her Claude plan.